"I'm allergic to walnuts," a customer tells a bakery's ordering chatbot. Two messages later she asks what is safe for her, and Claude asks whether she has any allergies. The bot's code sends only the newest message each time.

The Messages API is stateless by default, so nothing from an earlier request is carried into the next one. The application stores the conversation and sends the full history in `messages` with each request. In Python, the follow-up looks like this:

```python
message = anthropic.Anthropic().messages.create(
    model="claude-opus-5-6",
    max_tokens=1024,
    messages=[
        {"role": "user", "content": "I'm allergic to walnuts."},
        {"role": "assistant", "content": "Noted. What would you like to order?"},
        {"role": "user", "content": "What is safe for me?"},
    ],
)
```

Message threads, in beta, can keep a conversation on the API side, but a thread is best-effort and short-lived, so the application still keeps the whole conversation.